**Incident review: the summary that never printed**

*Summary.* A Python script asked a Claude Managed Agents session (beta) to list a project's dependencies. On some runs, part of the agent's output never reached the terminal.

*Cause.* The script called `client.beta.sessions.events.send` first and opened the event stream afterward. A session event stream provides real-time updates, but it carries only events emitted after the moment it opens. Anything the session emitted between the send call and the connection was not delivered on that stream, which made the result depend on timing.

*Fix.* The send call moved inside the stream's `with` block, so the listener exists before the work begins. Here `client` is the Python SDK client and `session` is the existing session.

```python
with client.beta.sessions.events.stream(session.id) as stream:
    client.beta.sessions.events.send(
        session.id,
        events=[
            {
                "type": "user.message",
                "content": [{"type": "text", "text": "List this project's dependencies"}],
            },
        ],
    )

    for event in stream:
        match event.type:
            case "agent.message":
                for block in event.content:
                    if block.type == "text":
                        print(block.text, end="")
            case "session.status_idle":
                break
            case "session.error":
                error_message = event.error.message if event.error else "unknown"
                print(f"\n[Error: {error_message}]")
                break
```

The loop prints the text blocks of each `agent.message` and exits when the session goes idle or reports an error.

*A symptom that was not part of the bug.* After the fix, an engineer noticed that text still appeared in whole pieces following a quiet period. That is expected. `agent.message` events are buffered, and each one is emitted only once the model request behind it has completed. Showing text while the model is still producing it takes a different mechanism: previewing responses with event deltas.